# Setup Checklist: Giving Claude Lasting Context

In the new Claude experience, Claude Cowork and chat are one, so the context you set up serves both quick questions and long tasks. The experience is rolling out on Pro, Max, and Ultra plans, and Team and Enterprise plans have it where Chat and Cowork unified is turned on.

- [ ] **Write preferences that should hold everywhere.** Instructions for Claude apply to every conversation. Set them in Settings > Your Claude, or in Settings > Account if you see the older Settings layout.

- [ ] **Group related work in a project.** A project holds files, instructions, and context for one body of work, such as a product launch. Projects work in every conversation.

- [ ] **Count on memory carrying into tasks.** What Claude remembers from your chats is used in the tasks it performs for you.

- [ ] **Connect the apps where your material lives.** Go to Customize > Connectors to link apps like Google Drive, Gmail, Microsoft 365, or Slack. They stay usable while Claude carries out a task, letting it fetch what it needs as it goes.

- [ ] **Capture a repeated method as a skill.** Skills teach Claude your preferred way of doing a task, and it follows those steps whenever the task comes up.

- [ ] **Add a plugin for your role.** A plugin packages skills and connectors together for a given role.

To choose among these, consider what you are supplying. A general preference belongs in Instructions for Claude, material for related work belongs in a project, a procedure belongs in a skill, and data held in another app comes through a connector.